**Using a gateway with the Code tab**

If you want local sessions in Claude Desktop's Code tab to use a gateway, the feature to configure is Desktop's third-party inference configuration. An environment variable is the wrong tool here. While you're signed in with a Claude account, Desktop fills in `ANTHROPIC_BASE_URL` with Anthropic's API host for each local session, which is why a gateway address you assign to that variable produces no change.